**Q: Our engineering leads keep asking me how the team uses Claude Code, and I'd love to put the numbers on an internal dashboard instead of answering by hand each time. Can I pull that data programmatically?**

A: You can, with the Get Claude Code Usage Report endpoint in the Claude API's beta Organization endpoints:

```
GET /v1/organizations/usage_report/claude_code
```

This call retrieves usage metrics for Claude Code users, aggregated by day. Anthropic describes its purpose as enabling organizations to analyze developer productivity and build custom dashboards, which matches your plan. Expect daily figures, since that is the level at which the metrics are aggregated. Its sibling report, `GET /v1/organizations/usage_report/messages`, is marked Legacy, while the Claude Code report has no such label.